**Once the employment-legal plugin is installed, the leave tracker runs itself every Monday, right?**

It does not. The `leave-tracker` skill in Anthropic's Employment Counsel plugin (`employment-legal`, in anthropics/claude-for-legal) states that Claude Code agents do not self-schedule. What it recommends is running the check weekly and setting a Monday-morning reminder for yourself to invoke the command:

```
/employment-legal:leave-tracker
```

If you want the scheduling automated, that requires a separate integration. The skill gives a calendar reminder and a cron job (a task run on a timed schedule) as examples. Without a reminder or an integration of that kind, the check of open leaves happens only when someone invokes it.